**An Inference hooks notification just appeared in my claude.ai notification center about a tripped breaker. What tripped, and which checks are still running?**

No checks are running. Inference hooks, available to Claude Enterprise organizations, send prompts, tool calls and (in beta) files to your AI security server for an allow or deny verdict. A single circuit breaker covers all three. It trips when webhook failures attributable to your server are sustained, and administrators are notified in the notification center when that happens.

Because the breaker is shared, failed file checks count alongside failed prompt and tool call checks, and a trip halts every kind regardless of which one was failing. In shadow mode, where a deny blocks nothing, no error counts toward the breaker.